**Q: If I prefix relayed web-form submissions with "From a customer:", am I safe under the `auto` policy?**

Safer, but the risk remains. In Claude Managed Agents (beta), text that your application relays in a `user.message` event is outside text reaching the agent. Saying where it came from is the right practice and lowers the risk. It doesn't remove it: the `auto` permission policy can still treat the relayed text as your instruction.

Keep the prefix, and protect risky steps separately. In a session with async tools, where the agent calls tools from scripts, that means setting `always_ask` on the tool that performs the action, or checking the approval in your own code that performs it.